Part two of the Claude SMB Tour, Anthropic's workshop series for small business owners, was announced in Lina Ochman's article of September 10, 2026. Anthropic said it would begin that fall, visit an all-new slate of cities, and start with Boston on September 16. The second leg was also meant to collect more feedback and learnings from small businesses and entrepreneurs to improve Anthropic's product.